**Q: We plan upgrades a year ahead. How new is Claude Opus 5.6, and when could it be switched off?**

Claude Opus 5.6 came out on December 21, 2026, and its status is Active (latest). Retirement will happen no sooner than December 21, 2027, one year after the release date. Read that date as a lower bound: it marks the earliest point at which `claude-opus-5-6` could be retired, and it is not a scheduled shutdown day. For planning, you can count on the model not being retired before December 21, 2027.